**The `deadline` argument of `timed_stream()`**

`deadline` is an optional argument of `timed_stream()`, the Python helper for streamed Claude API calls in the Claude Cookbook's latency optimization notebook. Its value is a `time.perf_counter()` reading. The helper sends the time remaining as the request's `timeout`, cuts the reply off when the deadline arrives, and raises `TimeoutError` with no retry. One exception applies: a connection that goes completely silent can overrun, since it ends only after no data has arrived for as long as was left when the request was sent.

```python
start = time.perf_counter()
if deadline is not None:
    if start >= deadline:
        raise TimeoutError
    request["timeout"] = deadline - start
```